**A silent startup exit on a machine short of memory**

When a Claude Code background session's process dies during startup and leaves an error behind, its row in agent view (research preview) displays that error. With no error written and no signal involved, Claude Code has no confirmed cause to report. If the host was also reporting low memory right then, it offers a guess, which is unconfirmed and may not be the real reason. That guess is the status text `possibly low memory — free some up and retry`.